Mintlify's Claude-based tools produced several customer outcomes in Anthropic's case study. At one enterprise customer, developer satisfaction scores rose from 3.8 to 4.6 out of 5 after the documentation assistant was implemented, and developers particularly appreciated getting instant answers during off-hours. For customers with thousands of API developers, the case study said the assistant translated to hundreds of support hours saved monthly. Mintlify customers also reported saving 8-12 hours per week on documentation maintenance.